The model ID for Claude Opus 5.5, the string that names the model on a platform, follows one rule with two exceptions. The rule is `claude-opus-5-5`, which holds on the Claude API, Microsoft Foundry, Claude Platform on AWS, and both the Google managed and Anthropic managed versions of Claude Models on Google Cloud. The exceptions are the Amazon Bedrock options. Amazon Bedrock uses `anthropic.claude-opus-5-5`, and Amazon Bedrock (bedrock-runtime) uses `global.anthropic.claude-opus-5-5`.